**Q: I've covered equities for years and care mainly about the valuation exhibits. What does the initiating-coverage skill insist on there?**

A: Seven valuation charts, numbered 28 through 34, are on the required list in the Task 4 chart index. This is the initiating-coverage skill in the equity-research plugin of Anthropic's financial-services repository. DCF below means discounted cash flow, and comps means comparable companies.

- chart_28: DCF sensitivity heatmap
- chart_29: DCF valuation waterfall
- chart_30: trading comps scatter plot
- chart_31: peer multiples comparison
- chart_32: valuation football field, with a horizontal bar for each valuation method's price range
- chart_33: price target scenarios
- chart_34: historical valuation multiples

Charts 28 and 32 are additionally tagged `[MANDATORY]`, making them two of the four charts that must be present.